A product manager has a minor feature ready and has been waiting days for the security team's sign-off. He asks whether any serious company lets teams clear their own small launches.

Anthropic does, under two conditions that Deputy CISO Jason Clinton described in his July 21, 2026 article on securing Anthropic's software development lifecycle. The company runs an automated project security review (PSR), an application in which Claude analyzes a project design document for potential vulnerabilities, with added context from an internal knowledge index.

The first condition came before any change in policy: the security team had to gain confidence that Claude was accurate in assessing risk. The second applies to each project: a team may approve its own project if Claude deemed the launch low enough risk. Self-approval therefore depends on Claude's assessment, not on the team's own view.